**Still refused right after the fix**

Five minutes ago Chidi, who handles cloud operations for a farm-equipment dealer, added the rule that should let Claude past the company's Google Cloud boundary. He retried in Slack at once, got the same refusal, and is about to undo his edit.

He should wait first. A VPC Service Controls perimeter change can take up to 30 minutes to take effect, and that includes the ingress and egress rules added for a Claude Tag Google Cloud identity connection, which lets Claude call Google APIs using a short-lived token.

To confirm that the rules work, Chidi asks Claude to run the request that failed. He does this in a Slack channel where the connection applies, because federated connections work only in agent sessions and not in a direct message with `@Claude`.